Three hundred schools get their bus-route notices from one scheduling vendor, whose engineer has begun a spreadsheet for vetting each school before Claude writes anything for it. She wonders whether one approval could cover the entire product instead.

On Claude Platform it can, under two conditions. For Enterprise Frontier Safeguards (EFS), a single user profile covers the whole application when the platform answers No to the question about its end users and also holds the key and bucket. On that path, the vendor skips the EFS eligibility check and skips the eligibility mark too.

Limits come with the shortcut. The profile is to be used only with that key and bucket, and it has to be approved for the whole application. A vendor on a cloud platform, including Claude Platform on AWS, asks its account team before creating any user profiles.